"Claude with Amazon Bedrock" is a course on Claude Academy, found at academy.claude.com. After a course introduction with an overview of Claude models, it moves through modules on working with the API, prompt evaluations, prompt engineering, tool use, Retrieval Augmented Generation, features of Claude, Model Context Protocol and agents. The API module includes lessons on making a request, system prompts, temperature, streaming and structured data.